"That address is already connected as a gateway. Enter your authorization server's own addresses, or remove the gateway first." is shown in Claude Tag's **Connect an authorization server** dialog. It means that the token endpoint or the **Issuer URL** value matches a gateway connected in one of the organization's bundles. The usual fix is to enter the token endpoint and issuer identifier that the server publishes. To give the address to the server instead, delete the gateway's connection from its bundle, then click **Remove** in the gateway's row of the **Gateways** table under **Federated agent access**.